**Q: Once I click "Add to memory," everything I pasted from my old AI assistant is guaranteed to be in Claude, right? I use legacy memory.**

There's no such guarantee. Memory imports into Claude are experimental and still in active development, and Claude may not always successfully incorporate the memories you import. That warning applies on the legacy memory experience, which shows Memory in Settings > Capabilities or a "Generate memory from chat history" setting in the updated layout. To check the result, click "Manage edits" to review what Claude extracted; updated memory appears within 24 hours. Imports are available on the web and Claude Desktop, but not currently for Enterprise organizations on legacy memory.